# How to handle SSH, WSL and worktree changes in Claude Desktop Code sessions (v5.1231.0)

Code sessions in Claude Desktop can run on SSH and WSL hosts and can work in a Git worktree, a separate working folder of the same repository. Version 5.1231.0 (2026-11-10) changed three parts of that workflow.

## 1. Sign in again when a session behind jump hosts drops

This applies to SSH sessions on Mac and Linux that pass through several jump hosts, the intermediate servers on the way to the target host. Once a jump host had asked for a password or code in this version, a dropped session stopped redialing it over and over. It retried rarely and told the user to sign in. When you see that request, sign in.

## 2. Read the card when a worktree session is refused

On SSH and WSL hosts, a worktree session pointed at a folder whose `.git` Git can't use was now refused in most cases. Earlier versions started such a session without a worktree. The card says why the folder was refused, so begin with that explanation.

## 3. Update the base branch yourself on third-party deployments

After making a worktree for a session, the app used to update the checked-out base branch in the background. On third-party deployments, v5.1231.0 stopped doing that. With the base branch checked out, run:

```bash
git pull
```

The third change was limited to third-party deployments, while the first depended on the operating system and the second on the type of host.